**One breakdown that spans projects, chats and sessions**

A cost figure for every value of a tag, wherever the work took place, comes from a single grouping in the Usage and Cost Analytics API (beta, eligible Claude Enterprise organizations). Projects, chats and sessions all feed the result. The grouping is written `tags.claude_apps[cost_code]` when the tag key is `cost_code`. An organization with a different key puts it between the brackets and leaves `claude_apps` unchanged.